Amara trained as a lawyer abroad and is preparing for a US bar exam. She is comfortable in some subjects, shaky in others, and unsure which list of subjects to work from.

The `study-plan` skill in the Law Student plugin of Anthropic's claude-for-legal repository takes bar subjects from the NCBE subject outline for the exam format, which may be NextGen, traditional UBE or state-specific. For a law school class, it uses the syllabus instead. In either case it confirms the list with the student by asking, "any subject I should add or drop?"

It then ranks the subjects by what Amara reports. Her weakest subjects get the most priority and more sessions. Her strongest subjects get the least priority, which does not remove them from the plan: they are still reviewed, but they are not drilled heavily.